A subagent or conversation branch on Claude Platform can reuse its parent's cached prompt state only under three conditions: a byte-identical prefix, the same model, and the same effort setting. Anthropic therefore advises care when forking conversations. Behind these conditions are general limits on cache reuse, namely that cached state is tied to one specific model, that reads have to match byte for byte over the full span of the prompt, and that entries last only for a limited time-to-live (TTL). All three are properties of Claude's prompt cache.